Students who visit the page for contacting Anthropic's Education team on claude.com find two paths meant for them, alongside the invitation to learn how Anthropic partners with academic institutions. One path is an application and the other is a sign-up. The application is for becoming a Claude Campus Ambassador, while the sign-up is for becoming a Student Builder.